**`run_batch`**

`run_batch` is the Python function that handles Claude's calls to the batch tool, a tool that invokes multiple other tools, in the Claude Academy course "Claude with Amazon Bedrock". It loops through `tool_input["invocations"]`, extracts each tool name, parses the JSON-encoded arguments and calls the application's existing `run_tool` function. Every result is stored with its tool name, and the collected list is returned.

```python
def run_batch(tool_input):
    batch_output = []
    for invocation in tool_input["invocations"]:
        tool_name = invocation["name"]
        args = json.loads(invocation["arguments"])

        tool_output = run_tool(tool_name, args)
        batch_output.append({"tool_name": tool_name, "output": tool_output})

    return batch_output
```